From chatbot-nodejs-quickstart, Zoom's Team Chat tutorial sample, the Zoom plugin's samples reference draws five best practices. All webhooks get signature verification. Credentials are kept in environment variables. Routes follow a modular structure. Errors are handled with try/catch. Webhooks receive an immediate response with status 200. The reference belongs to the partner-built Zoom plugin in Anthropic's knowledge-work-plugins repository.